Planning to build on Claude Opus 4.8 or Claude Opus 4.7 through Amazon Bedrock? Both are open to every Bedrock customer, as are Claude Sonnet 5, Claude Haiku 4.5, Claude Fable 5 and Claude Fable 5.1. That openness doesn't carry over to other Claude models automatically, since each model has access criteria of its own. For a model outside those six, look up its criteria in the AWS console under Amazon Bedrock model access.